Step 8 of the estate-and-tax-brief skill in Anthropic's Claude for Financial Advisors plugin is titled "Write Follow-Ups Back to the CRM". It directs Claude to draft one CRM task for each flag the brief surfaced, a flag being an item such as an unfunded trust or a titling mismatch. Each draft has a description, a priority and a suggested owner, who is either the advisor or the household's estate attorney. Claude is told to show the advisor the full draft list before creating anything.